**Q: I'm adding a settings dropdown where users of my app pick a Claude model. Can the options come from Anthropic rather than from a constant in my code?**

They can. The Models API in the Claude API lists the available Claude models along with their details, and you call it with `GET /v1/models`. As a direct HTTP request:

```
GET https://api.anthropic.com/v1/models
Authorization: Bearer <token>
anthropic-version: 2026-10-21
content-type: application/json
```

Here `<token>` is an access token or a Developer API key, and `2026-10-21` is an example API version. A Developer API key scoped to the organization also needs the `anthropic-workspace-id` header.